Anyone looking for healthcare `agent.yaml` templates aimed at the Managed Agents API (`/v1/agents`) will find a spot set aside for them in the Claude for Healthcare repository, but no templates so far. The README at that location states "Nothing here yet." That reserved, still-empty place is the `managed-agents/` directory of Anthropic's anthropics/healthcare repository on GitHub.